**Checklist: before presenting a ranked shortlist of Claude API cost levers**

Each lever on the list carries a savings ceiling, an upper estimate of what it could remove from the bill. Run these checks before showing the list to the application's owner.

1. **Unsupported levers are gone.** A lever that the target platform does not offer is listed as skipped, with the availability reason.
2. **Batchable traffic was segmented.** A usage profile grouped only by model hides which requests could run as batch. Group by `service_tier` to see what already batches, and narrow `time_bucket_width` so scheduled spikes become visible. The owner must say which of the remaining traffic can wait.
3. **The input-hygiene figure names its tokens.** It is the portion of input spend on reference material, tool schemas or oversized media that input-hygiene changes would remove or defer. Input those changes would leave in place does not count toward it.
4. **Overlaps are deflated.** When two levers claim the same tokens, only one can save them. A reference manual pasted into every prompt appears under both prompt caching and input hygiene, yet it is either cached or deleted. Size every lever unconditionally, rank the list, then lower each ceiling by what the levers above it already claimed. The adjusted figures must not add up to more than the bill.
5. **The ordering is labeled.** State that the list is ranked by savings ceiling and is not the application order. Prompt caching and the other free wins, which cut cost without lowering quality, still go in first. Effort and model choice trade cost for intelligence and go last.
6. **Evidence is attached.** Each number shows the profile data behind it.